An engineer who likes to read the fine print is deciding whether to let Claude look things up in his project notes. General promises do not satisfy him. He wants the exact names of the operations that Claude can call to fetch and find material.

The notes are in Roam Research, a networked note-taking tool that keeps pages and blocks in graphs. The listing for the Roam Research connector on claude.com names its tools, and these ten are among them:

```
get_page
get_block
get_backlinks
get_comments
get_graph_guidelines
list_graphs
search
search_templates
roam_query
datalog_query
```

They sit alongside the listing's description of what Claude can do: read and search pages, blocks, daily notes, comments and backlinks, run structured and Datalog queries across the graph, and load a graph's guidelines at the start of work.